**Request combinations that `browser_toolset_20260801` doesn't allow**

The browser use toolset (`browser_toolset_20260801`) restricts other parts of a Claude API Messages request. The API returns an `invalid_request_error` when the request sends the `fine-grained-tool-streaming-2025-05-14` beta header. It does the same for a `tool_choice` of type `tool` that names `browser` or one of the toolset's member tools, such as `screenshot`. A second browser toolset entry is rejected too, and so is any other tool named `browser`.